**Search and AI visibility research inside Claude**

Someone who wants to track rankings, study backlinks, research keywords or watch how visible a brand is can do that work inside Claude through a marketplace plugin. The scope takes in AI platforms as well as traditional search. The plugin that offers this is Ahrefs, which appears in the Claude marketplace on claude.com with the description "SEO & AI search analytics".